The `update` method under `client.organization.workspaces.members` sets a new role for someone who already belongs to a Claude Platform workspace. It is an Admin API call in the Anthropic Python SDK and needs Admin API credentials. The user ID is the positional argument, followed by the keywords `workspace_id` and `workspace_role`. That order is the reverse of `members.add`, which takes the workspace ID positionally.

```python
import anthropic

client = anthropic.Anthropic()

member = client.organization.workspaces.members.update(
    "user_01WxYzAbCdEfGhJkMnPqRsTu",
    workspace_id="wrkspc_01JwQvzr7rXLA5AGx3HKfFUJ",
    workspace_role="workspace_admin",
)
print(member.user_id, member.workspace_role)
```